Breezing is crypto accounting software built for accountants, finance teams and Web3 businesses. It appears in the Claude marketplace as a connector, and its listing describes the job in one phrase: "Categorize, reconcile and book crypto in your ledger". Adding the Breezing connector to Claude gives Claude access to the Public API that a team already uses behind the Breezing dashboard.